**Q: Our prompt library still dates from a Claude model older than Opus 5.5. Should we throw it out and write everything fresh for Claude Opus 5.6?**

No rewrite is needed. Start with the "Prompting Claude Opus 5.5" guide and bring your older prompts in line with it. Those prompts then serve as your starting point for Claude Opus 5.6.

From there, edit only in response to something you observe that matches a documented Opus 5.6 pattern, such as an agent that reads more documents than the task needs or a coding agent that calls tools before it shares a plan. Teams already running on Claude Opus 5.5 skip the first step: they keep their current prompts and change them only where such a behavior shows up.